`prior-auth-review-skill` in Anthropic's anthropics/healthcare repository splits prior authorization review into two subskills, or stages, that run in order. Subskill 1, Intake & Assessment, validates data, extracts clinical information and assesses medical necessity. Subskill 2, Decision & Notification, generates the authorization decision along with a provider notification. The final output of the workflow is called the Authorization Decision Package.